Three colleagues at an outdoor gear seller put questions to the same back-office assistant. One asks how the week went, another wonders whether the drop in tent sales is just the time of year, and the third wants to know what happened after a price went up. A single baseline would not suit all three. The `performance-insights` skill in Anthropic's anthropics/commerce-agents repository tells the merchant agent, the Claude-based agent for back-office staff, to choose the comparison period for the question and to name it. The prior period fits how the week went. The same period last year fits a swing that could be seasonal, such as the tents. Before and after a change fits a question about that change, such as the price increase. Each colleague should see the chosen period named in the answer.